**`ANTHROPIC_BASE_URL`, `ANTHROPIC_ENVIRONMENT_ID`, `ANTHROPIC_ENVIRONMENT_KEY`: a worker's settings**

These three variables configure a worker for a self-hosted Claude Managed Agents server. The admin CLI command `cma-server-admin bootstrap` prints them as `export` lines:

```text
export ANTHROPIC_BASE_URL='http://127.0.0.1:8400'
export ANTHROPIC_ENVIRONMENT_ID='env_...'
export ANTHROPIC_ENVIRONMENT_KEY='sk-ant-oat01-...'
```

They give the server's address, the environment's ID and the environment key, in that order. The server API key isn't one of them, and it should be kept off machines that run workers. Run each worker inside a container or VM that contains nothing you need to protect.